Pre-revenue startups, distressed or bankrupt companies, highly diversified conglomerates, businesses with unique models and private companies lacking comparable public peers are poor candidates for one of Anthropic's financial skills, by its own description. Better matches are valuing public companies for M&A or investment analysis, pricing an IPO or funding round, spotting valuation outliers, benchmarking against peers, preparing sector overviews and backing investment committee presentations. These lists come from comps-analysis, the comparable company analysis skill in the anthropics/financial-services repository on GitHub.